`docker buildx build` creates and pushes the image for `cma-egress`, the egress gateway proxy of self-hosted Claude Managed Agents on Kubernetes. Run it from the top directory of the installed release's archive, with the `REGISTRY`, `TAG`, and `PLATFORM` variables of your existing deployment:

```bash
docker buildx build --platform "$PLATFORM" -f kubernetes/egress/Dockerfile -t "$REGISTRY/cma-egress:$TAG" --push .
```

First disable automated sync in Argo CD or any similar tool, which can otherwise undo changes and restart what you stop. Keep it disabled until everything runs again and the tool's source matches the deployed state.